**Q: What guardrails does `/uninstall` have in Legal Builder Hub?**

Four safety rules are written into the `uninstall` skill of the Legal Builder Hub plugin, which ships in Anthropic's claude-for-legal repository:

1. Only uninstall community skills that were installed through the hub.
2. Never uninstall a skill belonging to a first-party plugin.
3. Confirm before removing files.
4. Log the uninstall.

The first two rules limit which skills Claude may remove, and both direct it to refuse when the named skill falls outside that scope. The third requires the user's explicit `yes` before anything is deleted. The fourth has Claude record the action in `install-log.yaml` so the audit trail stays intact.